Two added sentences separate a weaker prompt from a stronger one when you want work that exceeds a task's strict requirements. The bare request "Create an analytics dashboard" relies on inference. This version states the ambition outright and is more effective:

```text
Create an analytics dashboard. Include as many relevant features and interactions as possible. Go beyond the basics to create a fully-featured implementation.
```

Explicitly requesting the additional work is recommended for current Claude models, Claude Haiku 4.5 and Claude 4.6 and later models included. It belongs to the Anthropic prompting principle "Be clear and direct."